Running `git add .` could stage or commit untracked files like `.env`, so Claude Code 2.1.299 removed that suggestion from the messages displayed when `/ultrareview` fails to upload a repository. The same version put a time limit on side questions asked with `/btw`. In non-interactive sessions, 11 minutes without an answer now produces a timeout error.